A senior engineer carries the debugging routine for one stubborn kind of failure entirely in her head and wants an agent to follow the same steps. Sachin Malhotra captured his own routine for Anthropic's CI on-call agent, which runs on Claude Tag. In that setup, an orchestrator agent directs executor subagents that investigate an incident, and both are guided by an investigation skill with more detailed reference markdown files for each bug class, so they aren't searching blind. His August 18, 2026 article gives the example of a 617-line investigation skill for shadow divergence bugs, which encodes every step he takes during a typical investigation. He built it by troubleshooting with Claude turn by turn during one of the incidents and then having Claude create the file from that experience.